Typing "@" in a Linear issue, product manager Noor can't find the team's new Claude agent among the names offered. The developer who set it up had used his own personal access key and expected that to be enough.

A personal `LINEAR_API_KEY` won't put the agent in that list, according to the setup guide for the Linear × Claude Managed Agents quickstart. The agent has to exist as an app user in the Linear workspace, and the OAuth install creates one through these parameters:

```
scope=app:assignable,app:mentionable
actor=app
```

The guide calls `actor=app` "the load-bearing OAuth parameter". Together with those scopes, it creates the app user that shows up in the @-picker. The bridge, the server that relays between Linear and Managed Agents, must then post back as the app, using the OAuth token.